Tool-definition system messages, which the Claude API's `inline-tools-2026-09-15` beta uses to define tools mid-conversation through `tool_addition` blocks, become ordinary history once sent. They get no exemption from preserved thinking, the check that the conversation ahead of a replayed `thinking` block is unchanged. Rewording one of these `role: "system"` messages counts as a history edit, and so does deleting it. For earlier thinking to keep verifying, resend each message as it first went out and append a new message for any further change.